**Q: New user here. If I get a research report from the CoCounsel Legal plugin in Claude and think of another question afterward, I can just keep going in the same chat, right? And the report isn't lost if I step away?**

Correct on both points. The CoCounsel Legal plugin, which runs Westlaw Deep Research inside Claude for CoCounsel Legal subscribers, lets you ask follow-up questions in the same conversation without restarting the research. You can also return to a completed research conversation and retrieve the report later. The plugin's README in Anthropic's claude-for-legal repository illustrates retrieval with this prompt: "I asked you to research California non-competes earlier. Can you now retrieve the full report?"